A bench technician planning to measure protein concentration by UV light notices a zero next to one design, and a manager asks whether a stability score in the same table should decide anything. The descriptor list in the Binder Gauntlet back-tests (`binder-gauntlet/backtests.md`, anthropics/life-sciences) answers both questions.

Absorbance at 280 nm is given for a 1 mg/ml solution and is calculated from Trp and Tyr content. A value of zero means not measurable. The instability index, in the page's words, is "shown because it is asked for, not because it discriminates".

These two sit with other basic descriptors: length, molecular weight, the surface buried in the interface on the binder side, lysine count and helix-favouring residue share. All are computed from sequence or structure, and none is a lab measurement.